The `--decide` argument of `/regulatory-legal:comments` logs a decision on a tracked regulatory comment period. It is part of the `comments` skill in the regulatory-legal plugin of Anthropic's claude-for-legal repository. The entry names the item's ID, gives one of three decisions (filing, not-filing or waived) and adds a brief rationale, after which the tracker is updated.

```
/regulatory-legal:comments --decide CMT-001
Decision: [filing / not-filing / waived]
Rationale: "[brief — e.g., 'Rule doesn't apply to our model' or 'Filing comment on Section 3']"
```